**Q: A teammate mentioned "skills" in Claude Cowork. What are they, and do I need to memorize a command to run one?**

Skills are instruction files that let Claude complete a specific task in a repeatable way. People use them to encode their personal best practices, or their team's expertise, as a set of instructions Claude can follow again. No memorizing is required, because there are two ways to use one. You can name it directly with a slash followed by the skill's name:

```
/skill-name
```

You can also describe the task in plain language. Claude can recognize when a skill applies to your request and load it.